**Questions and answers about Aleph's data and tools for Claude**

*How many systems can feed Aleph?*
According to Aleph's Claude Marketplace listing, the number of integrations is 200+. A company's ERP (enterprise resource planning), CRM (customer relationship management) and HRIS (human resources information system) are named, along with spreadsheets and the data warehouse. The listing presents the result as clean, structured cross-system data in a governed source of truth.

*How does a user put a question to it?*
In plain language, the listing says. It also says users can build reports, run analysis and power automations across tools.

*Can an answer be followed back to its origin?*
The listing claims so for every output, describing each one as "traceable back to the source."

*Are there tools for comparing versions?*
Two of Aleph's listed tools are named for that: `compare_spreadsheet_versions` and `compare_table_versions`. Beside them in the list are `apply_template`, `clear_spreadsheet_range` and `copy_or_move_block`.

*Which tools mention dimensions or mappings?*
Dimensions appear in `delete_dimension` and `delete_dimension_value`. Mappings appear in `delete_mapping` and `delete_mapping_rules`.

*Is there a tool that names exchange rates?*
Yes, `delete_exchange_rate` is on the list. Aleph also lists `delete_calculated_item` for calculated items and `delete_check` for checks.